A developer working with the Zoom Windows Meeting SDK can pick a folder by need. Core architectural patterns are in `concepts/`, and complete working code is in `examples/`. Guides for solving problems sit in `troubleshooting/`, while reference documentation lives in `references/`. All four folders are under `meeting-sdk/windows/`, the layout used by zoom-meeting-sdk-windows, a skill in the partner-built Zoom plugin in the GitHub repository anthropics/knowledge-work-plugins.